**Did Anthropic decline this customer for EFS?**

A blank status can't answer that question. On Claude Platform, a blank Enterprise Frontier Safeguards (EFS) status arises when your organization lacks setup for programs or when the customer carries no eligibility mark, and it leaves the matter of a decline open. For a user profile that has been marked, the normal sign of a decline is the value `rejected` in `programs.efs` (C#, Go: `Programs.Efs`). The blank form is `null`, seen as `None` in Python and Rust, `nil` in Ruby and `Optional.empty()` in Java.